**Getting a useful result when a fix may not be possible**

An issue reported in Slack is not always something the team can fix, and that is often unknown until someone looks. To get value from Claude Tag in both cases, spell out an outcome for each: a draft pull request when a fix is available, and otherwise a post identifying who owns the issue and why it belongs to them. The prompt `@Claude investigate this. If it's something we can fix, open a draft PR; if not, post who owns it and why it's theirs.` gives Claude both branches of the task.